# FAQ for platform teams: flagged requests in Claude Code

These answers concern automatic model fallback, where Claude Code re-runs a request on another model after a safety classifier flags it.

**A subagent stopped with `Agent terminated early due to an API error` and a refusal message. What happened?**
Subagents that Claude launches with the Agent tool, built-in or custom, have no pause in which to ask about a flagged request. If **Switch models when a message is flagged** in `/config` is set to **Ask each time**, they can fail this way. The error can also appear under either option when no fallback model is available.

**How do we let subagents continue on a fallback model?**
Select **Switch automatically**. The subagent's request can then re-run on the fallback model, and the session's own model doesn't change. The same holds if no choice has been made yet. Selecting **Switch automatically** also means that the main conversation switches with no question asked.

**We use a custom deployment name such as `team-prod`. Which fallback models apply?**
On Amazon Bedrock, Google Cloud's Agent Platform, and Microsoft Foundry, a name that Claude Code doesn't recognize needs a mapping. If the deployment runs Opus 5 or later or Sonnet 5.5 or later, map that version's ID to the name in `modelOverrides` and complete the fallback setup for that version. With no mapping, Claude Code v2.1.312 or later picks the fallback models that it would use for a Fable model.

**A flagged request on one of those providers was refused instead of re-run. What should the user do?**
Run `/model`, choose a different model, and send the request again.